**Q: How many tools in the Pi Security plugin for Claude, and what areas?**

There are 21. They span design reviews, findings, gatekeeper issues and pull requests, a knowledge base, remediation plans, playbooks, report upload and threat models. The naming is almost uniform: 20 of the tools begin with the prefix `pi_`, such as `pi_findings_list` and `pi_knowledgebase_query`. The single exception is `whoami`, which carries no prefix. By count, design reviews and gatekeeper each get four tools, remediation plans and threat models three each, findings and playbooks two each, and the knowledge base, report upload and `whoami` account for one apiece.